**Q: Can the BILL integration for Claude only look up individual records, or can it give me an overview too?**

It does both, according to BILL's listing in the Claude marketplace. For lookups, Claude can search four kinds of records in BILL: bills, payments, invoices and card transactions. For an overview, the listing says Claude can summarize what is due, what is outstanding and what is trending. You could therefore ask Claude to find a particular invoice and then ask for a summary of what is currently due. All of this is reading and reporting, since the integration's access to BILL is read-only.